# The Generalization Gap in Eval-Driven Iteration

When a developer tunes a Claude-powered app with `/claude-api hillclimb`, the eval's cases are normally divided into a train split, whose failures guide the changes, and a held-out test split, which measures whether the changes generalize. The difference between the two scores is the generalization gap.

The final report exposes this gap through its per-round table. Each row holds the round number, a one-line description of the change, the train score, the test score, and the guardrail columns with their ratios to baseline. Placing train and test side by side lets a reader follow the gap from round to round. If train keeps climbing while test stays flat, the two are diverging, and the report says so explicitly instead of leaving the reader to notice.

A table with many rounds and columns contains many small movements. To keep attention on real ones, the table flags only those deltas that clear noise and suppresses or greys out the rest.

The same caution governs the headline, which is the run's actual claim. It gives the baseline test score and the winning round's test score, attaches a confidence interval to each, and states the delta. Train improvement can accompany it as supporting detail but never replaces it.

A headline delta must also survive a noise check. Overlapping confidence intervals, or a paired test over cases that isn't significant, place the delta within noise of zero. The correct report in that situation acknowledges the result in plain words, recommends against merging, and describes what could be tried with more budget.